The team insights table on the Claude Console's Claude Code dashboard gives API customers per-user figures for the date range chosen at the top of the dashboard, which defaults to the last 30 days. **Members** lists users and API keys with reported Claude Code usage in that range, showing API key users by key name and OAuth users by email address. **Spend** is each user's total API cost, an estimate for analytics purposes. **Lines accepted** is each user's total of lines that the Edit and Write tools added or removed in accepted edits.